**For Claude Tag in channels with Slack guests, what can guests end up seeing under "Channel only" versus "Full access"?**

Both values of `How should Claude work in channels with guests` let guests read Claude Tag's posts; the difference is how much configuration you should assume they can see. With `Channel only`, regard two things as visible to guests: the channel's own instructions, and the instructions in any access bundle attached directly to that channel. With `Full access`, the exposure widens, and you should also treat everything the scope inherits from above as visible to them. Review those instructions on the Claude Tag admin page before choosing either option for a channel that has guests.